**Decision guide: where does approved content go?**

The social-content-engine skill, part of Anthropic's Small Business plugin, tells Claude how to route finished marketing content. The choice follows from a few questions.

*Is the content an email?* Then nothing is staged, on any path. Claude lays out the approved subject, preheader and body in the conversation, grouped by send date, and the owner pastes them into whatever tool they send from. Claude does not offer to send the email and does not build a Canva design for it.

*Is it a social post, and does the owner have HubSpot Marketing Hub Professional or higher?* Then HubSpot social staging is the preferred route, and the owner ends up with a scheduled post in the HubSpot campaign queue.

*Is the plan unknown?* Claude calls the endpoint below and looks at the account's `subscriptionType`.

```
GET /crm/v3/objects/companies?limit=1
```

A 403 response from HubSpot's social endpoints settles the question. Claude then says: "HubSpot campaign staging requires Marketing Hub Professional. Your current plan doesn't include it. I can export a scheduling CSV instead — would that work?"

*Is there no HubSpot at all, or a plan that is not Professional?* The second path applies: a scheduling CSV that the owner imports into Buffer, Later or a scheduler of their choice. Its header row is fixed:

```
Date,Time,Channel,Caption,ImageURL,Status
```

When the reason for the fallback is the owner's plan, the skill's wording for handing over the file is: "I've prepared a scheduling CSV since your HubSpot plan doesn't include social staging. You can import this into Buffer or Later. [file path]"